**Should setup run again on a second Docker Compose host?**

No. When a second or third machine joins a Claude Enterprise MCP tunnel on Docker Compose, leave setup unrun on it and create no renewal schedule for the certificate. It uses the server certificate and certificate authority of the first host, the one set up earliest. What the new machine does need is its own IP allowlist entry, its outbound connections, and the remaining Docker Compose prerequisites. A machine in this role is called an added host.